`model` on the advisor tool definition can be changed mid-conversation, with two consequences in the Claude Messages API beta. The result type may change, because the advisor model that the executor consults determines whether advice is plaintext (`advisor_result`) or encrypted (`advisor_redacted_result`), so handle both. The change is also an edit to `tools`, which matters if the conversation contains thinking blocks. In that case, review the multi-turn guidance for the advisor tool before switching.